`tools: ["AskUserQuestion"]` is a Claude Agent SDK option that restricts Claude's toolset to a single tool, `AskUserQuestion`, which presents clarifying questions to the user. With nothing else available, Claude has to ask questions instead of taking actions like writing files or running commands. In the TypeScript AskUserQuestion HTML previews demo it is one of the `query()` options:

```ts
tools: ["AskUserQuestion"],
```